**Balance diff on the native asset, single wallet, TRES. Steps?**

Balance diff is configured as a balance rollup, which enables balance-diff-based activity tracking for specific assets. The tres-settings-management skill in the TRES Finance plugin for Claude Code tells Claude to resolve the wallet address to its `id` with `internalAccount(identifier: "0x...")`, read the wallet's current `platformSettings`, show the planned balance rollup, and ask for approval. Once approved, Claude executes the mutation. The skill's example uses Ethereum with a daily interval, and `{id}` stands for the resolved wallet ID:

```
setPlatformSettings(platform: ETHEREUM, internalAccountId: {id}, balanceRollupSettings: {assetIdentifiers: ["native"], interval: DAILY})
```

The identifier `"native"` refers to the chain's native asset.